**What happens after removing a gateway in Claude Tag**

Removing a gateway from the **Gateways** table leaves its federated connection in the bundle, but the address is no longer registered, so no token can be issued to Claude for it. An admin has two choices: re-register the identical address, which restores the existing connection, or delete the leftover connection from the bundle if the gateway is no longer wanted. While the connection remains and the address is unregistered, requests get HTTP 403 with "request blocked: this credential's audience isn't registered as a gateway for this organization".